A startup sells a tool that works for hours at a stretch, migrating old codebases to a new framework. It runs on Claude Opus 5 today, and the founders want a model built for long jobs, with room for a large repository and a lower price per token.

Claude Opus 5.5, launched on September 22, 2026, is a model for long-running agentic coding and knowledge work. Its model ID is `claude-opus-5-5`. It has a 1M token context window and 128k max output tokens, and adaptive thinking is always on.

Pricing per million tokens (MTok) is $4 / $20 USD, compared with $5 / $25 USD for Claude Opus 5. To switch, the team sets the model in its requests:

```json
"model": "claude-opus-5-5"
```

They should also remove any `thinking` setting of type `disabled` or `enabled`, because Claude Opus 5.5 returns a 400 error for both.